**Q: Tool names for accounts and attachments in the Intuit QuickBooks Plugin for Claude?**

The plugin's listing in the Claude marketplace shows five account tools and three attachment tools. The account tools all begin with `accounts_`:

```
accounts_balances
accounts_create
accounts_get
accounts_search
accounts_update
```

The attachment tools all begin with `attachments_`:

```
attachments_delete
attachments_search
attachments_upload
```

Each group in the Intuit QuickBooks Plugin for Claude has its own search tool, `accounts_search` and `attachments_search`. The account names also cover balances, create, get and update, while the attachment names cover delete and upload. These eight appear in the same Tools list as the plugin's `bank_feed_` tools.